# Decision guide: two infrastructure choices for a Zoom Video SDK app

The Zoom plugin's Video SDK skill, `build-zoom-video-sdk-app` in anthropics/knowledge-work-plugins, offers two options in each of two setup areas.

## How will the frontend reach the signature endpoint?

The signature is the JWT that authorizes a join, and the endpoint that supplies it must be accessible from the frontend without CORS issues.

**Same-origin proxy (the recommended option).** Nginx forwards `/api/` to the backend, so the browser can use a relative URL such as `fetch('/api/signature', { ... })`.

```nginx
location /api/ {
    proxy_pass http://YOUR_BACKEND_HOST:3005/api/;
    proxy_http_version 1.1;
    proxy_set_header Host $host;
}
```

**CORS configuration.** An Express.js backend allows the app's origin explicitly, with the real domain replacing the placeholder.

```javascript
const cors = require('cors');
app.use(cors({
  origin: ['https://your-domain.com'],
  credentials: true
}));
```

The skill warns that browsers block mixed content, meaning an HTTPS page that calls an HTTP API.

## How will Zoom authenticate to the recording bucket?

This question applies to BYOS (Bring Your Own Storage), the Video SDK feature in which Zoom writes cloud recordings directly to the customer's Amazon S3 bucket so that nothing has to be downloaded. Before choosing, confirm the two prerequisites: an AWS S3 bucket, and a Video SDK account with the Cloud Recording add-on, which Universal Credit includes.

- Pick an **AWS Access Key** when simpler setup matters most.
- Pick **Cross Account Access**, which works through IAM role assumption, when security matters most. The skill describes it as the more secure of the two.